**Answering email while Claude operates another Mac app**

Lucia builds a macOS budgeting app and lets Claude Code click through its screens to check them. She used to plan those runs for her coffee break and keep her hands off the keyboard, although she would have preferred to get on with her inbox.

The feature involved is computer use, in which Claude uses the apps that she allows. Claude Code 2.1.340 (December 8, 2026) changed computer use on macOS 15 or later to work in the background, so that a person can keep using the Mac. On her macOS 15 laptop, Lucia can write email while Claude works in the budgeting app.

If she prefers the earlier behavior, she opens `/config` and changes "How Claude uses the apps you allow". The background change was stated for macOS 15 or later only.